**Decision guide: choosing a credential source for a Claude Tag self-hosted Agent Proxy**

In a self-hosted environment, Claude Tag sessions use connectors through a self-hosted Agent Proxy, which adds credentials to their requests. It draws on its secrets file, its own cloud identity, or credentials saved in your organization's settings. These questions help you pick.

**Should Anthropic store the credential?**
Save it in your organization's settings. Anthropic holds it, and a static secret such as a password, a bearer token or an AWS secret access key is passed to the proxy when a request calls for it.

**Should the proxy read the secret on its own side?**
Use the secrets file. A secret from that file isn't sent to Anthropic, and neither is a Google Cloud ID token that the proxy creates, unless one of these happens:

- The entry's `allowed_hosts` includes an Anthropic host.
- A response gives the value to the session. A service can echo it, and a call using the proxy's cloud identity can return it. Whatever the session reads can reach Anthropic, for instance in its transcript.

**Do you want the proxy to stop accepting secrets from organization settings?**
By default it accepts them, but you can set it to refuse. Anthropic then refuses requests through that proxy that depend on any of the following:

- saved secrets
- header values set in a rule
- tokens for an OAuth sign-in
- tokens made from a saved private key or service account key

Two things keep working under that setting. Credentials built on a secret reference (an id pointing to a secrets-file entry) still function, and the proxy still receives the Anthropic API tokens it keeps for runners and sessions.